**Q: I saved a new restriction in the Enterprise Admin Console, but a few laptops running an older Claude Desktop ignore it. Shouldn't a centrally hosted setting apply everywhere?**

A setting takes effect only on Claude Desktop releases that support it. A device on an earlier release gets the new restriction only after it updates. To find the release you need, check the configuration changelog, which lists the release that added each key, and compare it with what those laptops run. Bringing them up to that release or a later one makes the setting apply. The update policy itself is on the **Telemetry & updates** page under **Organization settings > Desktop 3P**.